Reviewing a pull request for a podcast-editing assistant, a lead engineer sees that a colleague added `context_management` to the `/v1/messages` calls so that old transcript-search results get dropped during long editing sessions. The diff changes the request body and nothing else.

One piece is missing. That parameter belongs to context editing, the Claude API feature that clears specific content from conversation history before the prompt reaches Claude. Context editing is in beta on every model and requires this beta header:

```text
context-management-2025-06-27
```

The header is named after context management rather than "context editing", and its date is written with hyphens. It differs from the strategy identifiers, `clear_tool_uses_20250919` for tool results and `clear_thinking_20251015` for thinking blocks, which have their own dates. The reviewer asks for the header to be sent with those requests.